Sentences that survive the condensing of a Summary in a clinical trial forecast report keep their full length. The only permitted way to reduce such a part is to remove entire bullets or sentences that carry lower load, meaning less weight in the ranking of the forecast's uncertainty. Step 5 of the condense_part prompt, which belongs to Anthropic's Clinical Trial Forecast skill, sets this rule for Claude.